**Labeling sessions in a Claude Code status line**

A session that shows only a default display name like `my-app-3f` gives a Claude Code status line script no name to print, because that default isn't passed along in the JSON. A name becomes available in two situations: the user picks one through `/rename` or `--name`, or an AI-generated title for the session exists. With neither, the key is simply absent from the input. The field in question is `session_name`.